After Claude has produced a summary on Amazon Bedrock's `bedrock-runtime` endpoint, the follow-up requests carry an obligation: any of them that includes the returned block must send the `compact-2026-09-04` beta again. The block in question is the single `compaction` content block from the summary response. All of this traffic goes through InvokeModel, since Converse cannot be used for it, and the model must be a supported one. The beta feature is compaction on demand.